**A conversation about a support agent that went quiet**

Two engineers look at logs from a ticket-investigation agent on Claude Sonnet 5.5. It uses `type: "between_tools"`, a thinking setting on that model that needs no beta header. With it there are no reasoning blocks, and every `thinking` block that has text is a progress update, a short note that Claude writes before a tool call.

**Priya:** The customer-facing timeline had many more entries last week. Did our parser break?

**Tomás:** The parser is fine. We changed two things, and both reduce the number of notes. We raised effort, and we added lookups that lengthen each investigation. Claude Sonnet 5.5 writes fewer updates at higher effort, and it writes fewer in long chains of tool calls.

**Priya:** I raised effort for the harder tickets and didn't think about the timeline.

**Tomás:** That is the catch for any application that shows these notes to users. With higher effort there are fewer of them to display.

**Priya:** The long tickets look the emptiest. Can we get more notes there?

**Tomás:** Our system prompt never mentions updates, so we can ask for them there. That is one way to get more from an agent that is far into a sequence of calls.

**Priya:** Will every call get a note after that?

**Tomás:** We can't count on it. A tool call has at most 1 update before it, and Claude can skip any of them. A block can also arrive empty, and we show nothing for it.

**Priya:** Some short remarks appear as `text` blocks in these logs.

**Tomás:** On Claude Sonnet 5.5, notes longer than a sentence or two are progress updates, and shorter remarks stay `text`.